**I added a computer use toolset entry to a Claude API request that worked fine before, and now it gets rejected. The request also has the `fine-grained-tool-streaming-2025-05-14` header. Related?**

Yes, that pairing causes a rejection. The Claude API refuses any request that sends the `fine-grained-tool-streaming-2025-05-14` beta header together with a computer use toolset entry, and the same applies to a browser use toolset entry.

Delete the header to fix it. You can still have fine-grained tool streaming, which delivers tool input as Claude writes it without server-side buffering: set `eager_input_streaming` to `true` on whichever user-defined tools need it. That per-tool field is the header's replacement.